When several agents share one secret, stealing it yields the access of all of them combined, and revoking it interrupts every one. Anthropic's Zero Trust for AI Agents guide avoids both problems by giving each agent instance credentials of its own, supplied at runtime by a secrets management system that records access and allows emergency revocation, and never written into code or configuration files. This control is known in the guide as credential isolation.